The header value `managed-agents-2026-04-01` unlocks cloud environments in Claude Managed Agents, a beta feature. An environment is the sandbox configuration that a developer creates once and references by ID when starting sessions. Working with such environments, as in this Python SDK call, requires that beta header:

```python
environment = client.beta.environments.create(
    name="python-dev",
    config={
        "type": "cloud",
        "networking": {"type": "limited", "allow_package_managers": True},
    },
)
```